**Q: I looked for audit entries after listing models and creating a skill through Claude on Google Cloud. Am I supposed to check Admin Activity?**

Look at Data Access instead. Claude Models on Google Cloud (Anthropic managed) has two audit log types, Data Access and Admin Activity, and Data Access is the type a route has unless it is specifically marked otherwise. The Messages, message batches, models, files, and skills routes all fall under Data Access. That includes routes that change something, such as `POST /v1/skills`, as well as plain reads such as `GET /v1/models`. Data Access logs have to be turned on, so confirm that they are enabled before concluding that entries are missing.